Semantic Versioning, specified at https://semver.org/spec/v2.0.0.html and known as SemVer, is the scheme that the `anthropic` Python package (Anthropic's SDK for the Claude API) generally follows. "Generally" matters here, because certain backward-incompatible changes may be shipped in minor versions. These are changes limited to static types, changes to internals not intended or documented for external use, and changes not expected to impact the vast majority of users.